Executive sponsorship and unified customer data come first, and only afterward one controlled AI pilot: this is the sequence that Anthropic recommends for retailers whose readiness self-assessment totals between 8 and 15 points. The total is the sum of eight dimension scores, each on a scale of 1 to 6. In Anthropic's Enterprise AI Transformation Guide for Retail, that score range is called Building Readiness.